**Q: What changes in my Claude Code plugin config when I move an MCP server to a different transport?**

The plugin-dev toolkit's reference on MCP (Model Context Protocol) server types shows two migrations. Going from stdio to SSE (server-sent events) means deploying the server and replacing `command`/`args` with a type and URL. Before:

```json
{
  "local-server": {
    "command": "node",
    "args": ["server.js"]
  }
}
```

After:

```json
{
  "hosted-server": {
    "type": "sse",
    "url": "https://mcp.example.com/sse"
  }
}
```

Going from HTTP to WebSocket means changing `"type": "http"` and its `https://` URL, such as `https://api.example.com/mcp`, to `"type": "ws"` and a `wss://` URL:

```json
{
  "realtime": {
    "type": "ws",
    "url": "wss://api.example.com/ws"
  }
}
```

The reference credits the WebSocket move with real-time updates, lower latency and bi-directional communication. All URLs here are examples.